Waiting for a confirmation from your Anthropic account team is the last step in preparing an Anthropic-hosted Claude in Microsoft Foundry deployment for user profiles. To get there, give the team the ID of the organization where your end customers' profiles are created, along with the Azure tenant ID of your Foundry resource. With those two values, the request is to link the organization holding the Foundry resource, which is the setup that comes first on this platform.